**`claude agents` trust prompt and Remote Control photos in Claude Code 2.1.225**

`claude agents` gained a workspace trust prompt in Claude Code 2.1.225. The prompt appears for untrusted directories, which matches how the `claude` command behaves. The release also improved Remote Control's handling of photos attached from the Claude app: they are now shown to Claude directly, where they had been read from disk with a separate tool call.